A real estate listing tool collects floor plan PDFs in several ways. One part of the code has only a path on disk, another already holds an open file, and a third needs to state the name and type itself. The developer has written a helper that converts everything into one shape before uploading.

The Claude Files API doesn't need that helper in Python. In the Anthropic Python SDK 0.124.0 or later, the `file` argument of `client.files.upload` accepts three forms: a `(filename, content, content_type)` tuple, a `pathlib.Path` or any other `PathLike`, or an open binary file object.

```python
import anthropic
from pathlib import Path

client = anthropic.Anthropic()

client.files.upload(file=("plan.pdf", open("plan.pdf", "rb"), "application/pdf"))
client.files.upload(file=Path("plan.pdf"))
client.files.upload(file=open("plan.pdf", "rb"))
```

With a path, the SDK reads the file for you. That read is async-safe with the `AsyncAnthropic` client, which suits an asynchronous service.